**Can the placeholder result say anything?**

*When I answer a slow tool call with `status: "running"`, I have no output yet. I thought the block had to be empty until the job finishes.*

It can carry text. With async tools on the Claude Messages API, a running result (a `tool_result` that leaves the call open) may hold `content` next to its status. Use it to tell Claude what your application started:

```json
{
  "type": "tool_result",
  "tool_use_id": "toolu_01",
  "content": "Started job 12. The tests are still running.",
  "status": "running"
}
```

The text informs Claude, while `status: "running"` is what keeps the call open. The real outcome goes in a later `tool_result` with the same `tool_use_id`. Running results require Claude Opus 4.8 or newer and return a 400 error on older models.